A task such as "Save a picture of a cat to my desktop" needs software to work in: a browser to find the image, perhaps a file manager afterward. With Claude's computer use tool, such programs are installed in the sandboxed environment ahead of time, so Claude can open and use them. That environment runs Linux, and its preinstalled software includes Firefox, LibreOffice, text editors and file managers. This part of the computing environment is simply called the applications.